**I created the agent, an admin paused it, and now I want to archive one session so its interrupted call never reruns. What should I know? We run self-hosted Claude Managed Agents.**

First, you may need that administrator. With the built-in roles, only an administrator can archive a session during a pause that an administrator set.

Archiving does achieve your goal: it prevents the interrupted call from being repeated. The cost is that it's permanent, and the session can lose `/workspace` at the stack's next check, which can come at once. So work in this order:

1. Follow all the steps to stop the session's sandbox.
2. Copy the files you need, with a tool such as `tar` that doesn't follow symbolic links.
3. Archive the session.